**Q: Reviewing a Java pull request that calls `setNextParams()` on every pass so that Claude always has token headroom. What should it do instead?**

Move the call into a branch that fires only when the stop reason is `max_tokens`. In the Claude API's Java SDK tool runner (beta), `setNextParams()` discards the yielded message and re-sends the same conversation prefix, here with a larger budget. Restricting it to truncated turns keeps the loop converging: normal turns are appended automatically, and the runner exits once no tool calls remain. Double the limit up to a ceiling, 8192 in this example, and break when you reach it:

```java
long ceiling = 8192;

for (BetaMessage message : runner) {
    if (BetaStopReason.MAX_TOKENS.equals(message.stopReason().orElse(null))) {
        long current = runner.params().maxTokens();
        if (current >= ceiling) {
            break;
        }
        long doubled = Math.min(current * 2, ceiling);
        runner.setNextParams(runner.params().toBuilder()
            .maxTokens(doubled)
            .build());
    }
}
```